**`source` field in the Get RBAC Role response**

`source` is an object, not a plain string, in the example response of the Claude API's beta Get RBAC Role endpoint, and it has a `type` field of its own. The example RBAC (role-based access control) Role has the `display_name` "Project Editor" and a `source` whose `type` is `built_in`:

```json
"display_name": "Project Editor",
"source": {
  "type": "built_in"
}
```

The RBAC Roles API is available to Claude Enterprise organizations only.